Easier onboarding and less overhead were the benefits Anthropic claimed on May 1, 2024 for a set of administrative tools it was adding to Claude. The tools let a team control two things: the management of its users and the management of its billing. They arrived as part of the new plan for teams announced that day, the Claude Team plan.